**We provision our Claude Team plan users through SCIM. Which seat type do new users land on, and can we control it?**

By default, anyone added through JIT or SCIM provisioning is automatically given the highest-available seat type at the time they're added. You have two ways to get a different result. After the fact, Admins and above can manually change a user's seat type in Organization settings > Members. Up front, you can enable group mappings with JIT or SCIM, which provision users straight onto a specific seat type, Standard or Premium, instead of leaving them on the automatic assignment.